The translation agent at a subtitle studio got a better system prompt yesterday, yet the project-manager agent that assigns it work still gets output in the old style.

This is expected behavior in Claude Managed Agents (beta). Agents are versioned, and the manager names its helper in a `predefined_agents` list, which exists under both `subagents` and `workflows` in the `multiagent` block. Updating the translator created a new version of the translator only. Agents that list it are left unchanged, and each one keeps pointing at the version it referenced before.

To roll out the new prompt, the studio updates the project-manager agent so that its list references the translator's new version. If several agents list the translator, each needs its own update. A `predefined_agents` list in an update replaces the stored list, so the request should carry the manager's other helpers too.